A Modal Sandbox, charged to your Modal bill, goes to any person who is able to create a session in your workspace using the `environment_id` of your self-hosted environment. Trust is therefore drawn at the level of the environment. Anthropic gives this warning in the README of its claude-quickstarts Modal self-hosted sandbox demo (`managed-agents/self-hosted-sandboxes/modal`), which runs managed-agent sessions in Modal Sandboxes and calls the environment "the unit of trust."